A freight company's route-planning agents use several models, and the company's proxy expects the model's name inside the request path. The developer wonders how one configured address can serve all of them.

On a self-hosted Claude Managed Agents server with `inference.provider: gateway`, the address that receives model calls is `inference.gateway.url` (environment variable `CMA_INFERENCE__GATEWAY__URL`). It is required. When `inference.gateway.format` is `bedrock-invoke` or `vertex-raw-predict`, the placeholder `{model}` marks where the model ID goes, so a single URL covers every model. The `vertex-raw-predict` format adds a rule: the URL must end in `/{model}:rawPredict`.

```yaml
inference:
  provider: gateway
  gateway:
    format: vertex-raw-predict
    url: "https://llm-proxy.example.com/models/{model}:rawPredict"
```

The host and the `/models` segment here are the freight company's own. Only the ending is fixed by the format.